**Which seat types the Tier dropdown lists (legacy Claude Enterprise plans)**

The **Tier** dropdown in Organization settings > Members shows only the seat types that the plan already owns. On legacy Claude Enterprise plans with Chat and Chat + Claude Code seats, two cases follow. If the plan includes Chat + Claude Code seats and all of them are assigned, you are prompted to purchase one. If the plan has no seats of that type, one has to be purchased first.